Image passing in the MCP connector, which gives Claude the actual image when a tool returns one in its result, was announced as a beta on December 18, 2026. Anthropic's Claude changelog says it is for developers who connect to remote Model Context Protocol (MCP) servers directly from the Messages API. The entry lists the account type as API.